**Following Claude Code Desktop permission mode changes**

Claude Code Desktop's auto-permissions mode and bypass-permissions mode each have their own organization setting, and the Compliance API activity feed (`GET /v1/compliance/activities`) logs them under separate types. Either change shows up in the `updates` of a `claude_organization_settings_updated` activity, with a boolean or null in `previous_value` for the old state and in `current_value` for the new one. An auto-permissions change has the type `claude_code_desktop_auto_permissions_enabled`, while a bypass-permissions change has the type `claude_code_desktop_bypass_permissions_enabled`.